The Claude Agent SDK is what Vibecode uses to let its users create agentic apps, meaning applications with AI capabilities built directly into them. In Anthropic's case study on Vibecode, CEO Ansh Nanda said: "We don't want people to just be able to build apps with AI. We want people to push the edges of possibility and actually create agentic apps. We believe vibe coders will be pushing the boundary with what is possible, not just creating simple applications."